**What is `mcpdo`?**

*It came along with `@modelcontextprotocol/inspector` and I don't recognize it. I'd actually love something that doesn't reconnect to my server for each command. Is that what it does?*

That is exactly its job. `mcpdo` is a connection client that the `@modelcontextprotocol/inspector` package installs alongside the MCP Inspector. It connects to a Model Context Protocol server one time and then holds that connection open while you run many commands against it. It is built on the same core as the Inspector's Web, CLI and TUI clients. Keep in mind that `mcpdo` is experimental.